Membership in the organization's default workspace comes automatically to every Anthropic service account, the non-human `svac_...` identity used by workloads on the Claude API. Other workspaces are different: the service account must be added as a member of each one where it should act. The requirement covers federated tokens from Workload Identity Federation as well as service account keys scoped to the organization. If the service account isn't a member of the token's workspace, the Workload Identity Federation exchange fails.